Each visit to the meal planner on a PHP fitness-coaching site adds another copy of this message to the logs:

```text
Anthropic: ANTHROPIC_API_KEY and ANTHROPIC_AUTH_TOKEN are both set. Using ANTHROPIC_API_KEY.
```

It comes from v1 of the Anthropic PHP SDK for the Claude API, the release for API version `2026-10-21`. The site builds `new Client()` with no credential argument, and both variables exist in its environment. The client resolves the tie by sending the key, and its `authToken` property is left empty.

The first client built this way writes the warning with `error_log()`, once for each process. On a web server that works out to once for each request, which explains the volume. To stop it, unset whichever variable the site doesn't use. If the token was the intended credential, remove `ANTHROPIC_API_KEY`, since the key wins while both are set.